Sorting the failures of a cron-scheduled deployment in Claude Managed Agents (beta header `managed-agents-2026-04-01`) starts with `GET /v1/deployment_runs?deployment_id=...&has_error=true`. Archived resources appear as `agent_archived_error`, `vault_archived_error` or `environment_archived_error`. A vault that cannot be found appears as `vault_not_found_error`, and a rate-limited trigger as `session_rate_limited_error`. The value `unknown_error` can occur too, and other types exist, so alerting code should allow for them. Each of these strings is found in the `type` field of the deployment run's `error` object.